**Briefing: the default palette of the 3-statement-model skill**

*Subject.* The 3-statement-model skill in Anthropic's anthropics/financial-services repository sets a default look for the financial model templates Claude completes.

*Scope.* The palette is a default. It gives way when the user specifies otherwise, and a template with its own color scheme is followed instead.

*Restraint.* Cell fills are limited to blues and greys, which the skill totals as 3 blues, 1 grey and white. Greens, yellows, oranges and multiple accent colors are not to be introduced as fills.

*Principle.* Color works on two channels. Font color signals what a cell is: an input, a formula or a link. Fill color signals where you are: a header, data or a check.

*Specification.*

| Element | Fill | Font |
|---|---|---|
| Section headers (IS / BS / CF titles) | Dark blue `#1F4E79` | White bold |
| Column headers (FY2024A, FY2025E, etc.) | Light blue `#D9E1F2` | Black bold |
| Input cells (historicals, assumption drivers) | Light grey `#F2F2F2` or white | Blue `#0000FF` |
| Formula cells | White | Black |
| Cross-tab links | White | Green `#008000` |
| Check rows / key totals | Medium blue `#BDD7EE` | Black bold |

*Points to notice.* Green appears once in the specification, as the font of cross-tab links, and those cells keep a white fill. The three blue fills belong to section headers, column headers, and check rows or key totals. Because inputs, formulas and links can all sit on white, the font color (blue, black or green) is what tells them apart.